**How many subdomain levels does a Claude Tag wildcard host reach?**

*I'm used to wildcards that cover a single label, so I was about to write separate hosts for names like `eu.api.example.com`.*

One wildcard is enough for those. In the Claude Tag API (beta, Claude Enterprise organizations only), the host `*.example.com` in a domain entry matches every host under `example.com` at any depth, so `api.example.com` and `eu.api.example.com` both fit.

What it leaves out is `example.com` itself. The exact form works the other way: `example.com` matches that one host and none of its subdomains. An allow or block entry meant for the bare name and everything beneath it lists both:

```json
{"hosts": ["example.com", "*.example.com"]}
```

That object is the entry's `match` value.